If you want to know which parts of an NDA triage draft from Claude Cowork to check first, ask Claude to mark its own uncertainty by adding "flag anything you're not confident about" to the prompt. If instead the draft's structure or voice differs from what your team prefers, give Claude something to match: place an example you like in the working folder next to the NDA playbook and template. The two practices are called flagging uncertainty and adding an example to match.